**The "stronger model at lower effort" pattern**

"Stronger model at lower effort" describes a frequent result of Claude cost searches: the cheapest configuration pairs a more capable model tier with a lower effort setting. The stronger model tends to use fewer tokens on the same task, which lets it win on cost as well as on eval score. That token saving is a measured direction only. It has no fixed magnitude that a developer can assume ahead of time.